**`claude plugin validate` passes without a `hooks` line**

`claude plugin validate`, run in your shell with a mod's directory as in `claude plugin validate ./first-mod`, checks what Claude Code reads from the mod's files without starting a session. If it passes but its output lists no `hooks` line, `hooks/hooks.json` either has no `modules` key or has the key misspelled. Add this entry to that file:

```
"modules": ["./register.js"]
```